**Q: How does Andy Fang run several Claude Code sessions on the same repo without them colliding?**

He uses a git worktree. In Anthropic's Office Hours interview with Boris Cherny, DoorDash co-founder and CTO Andy Fang said he has multiple repositories set up and tries to keep a couple of Claude Code sessions going at a time. When he wants more than one session on a single repository, he uses a git worktree, which he said allows him to code in that repo without conflicts. His answer came after Cherny asked whether he works with one session at a time or a bunch of them.